**Q: I write Python and was told computer use means handling every raw tool call yourself. Still true?**

Handling the calls yourself is one option, but it isn't the only one. For `computer_toolset_20260801`, the Python SDK has a computer toolset class, and the TypeScript SDK has one too. The class is in beta, so factor that into your plans. A partner's integration is another recommended place to begin.

The manual route remains available. In that case your application reads each `tool_use` block marked `"toolset_name": "computer"`, executes it in your own environment, and returns a matching `tool_result` block before calling the API again.